Closing the Claude app on an iPhone, iPad, or Android device does not stop a Claude-made widget from working with outside sources. Once the user has allowed access, the widget can draw on a connector or on websites and can put requests to Claude while the app is shut. This capability belongs to Claude's Home Screen widgets, announced in beta in the Claude changelog on December 14, 2026.